**How to stop, skip and resume commercial-legal setup**

These steps apply to `/commercial-legal:cold-start-interview`, the setup interview of the commercial-legal plugin in anthropics/claude-for-legal. The interview produces a practice profile describing how a contracts team works.

1. **To skip a document.** When asked for an upload or a seed document (a sample signed agreement), you can paste it, give a file path, or say "skip for now." The skill directs Claude to record a skipped item as a gap in the profile, which you can fill later.

2. **To stop partway.** Say "pause", "stop" or "let me come back to this". Claude is instructed to save a partial configuration at `~/.claude/plugins/config/claude-for-legal/commercial-legal/CLAUDE.md`, with this comment at the top:

```
<!-- SETUP PAUSED AT: [section name] — run /commercial-legal:cold-start-interview to resume -->
```

Unanswered fields are marked `[PENDING]`, a marker distinct from `[PLACEHOLDER]`.

3. **To pick up again.** Run `/commercial-legal:cold-start-interview` once more. On finding the paused file, Claude should name the section where you stopped, tell you that your earlier answers are saved, and ask whether to continue or start over. Questions you already answered are not to be repeated.

4. **To settle what is still open.** Before the profile is written, the skill has Claude list every question that was skipped or answered with a placeholder. It gives particular attention to the playbook positions, the "one thing" (your deal-breaker) and the seed agreements. You are asked whether to fill these now or leave them as placeholders, and Claude is to wait for your answer.

The skill prohibits writing a profile with silent gaps. Each placeholder is meant to reflect your deliberate decision to skip, and never a question that scrolled past unnoticed.